The `io.modelcontextprotocol/tasks` extension of the Model Context Protocol (MCP) lets a server answer a `tools/call` request with an asynchronous task handle, which the client polls for the eventual result. SEP-2663, the proposal created on 2026-04-27 that defines this extension and has reached Final status, states that it is not wire-compatible with the experimental tasks feature of the `2025-11-25` MCP release. As one example of the gap, the older feature's `tasks/result` method is removed in the extension. The SEP is a historical record of the accepted design, and the current MCP specification holds the authoritative requirements.